For a university lab's automation agent, a research programmer wants to see each shell command in her own code when the agent tries to use it. She knows what to check but not what her function will receive.

The Claude Agent SDK for Python handles this with a hook, a Python function that the Claude Code application invokes at specific points of the agent loop. The callback is written as an async function with three parameters, such as `input_data`, `tool_use_id` and `context`. In a `PreToolUse` hook, the name of the tool being called is in `input_data["tool_name"]` and its arguments are in `input_data["tool_input"]`. For the Bash tool, the command text comes from `tool_input.get("command", "")`.

```python
async def check_bash_command(input_data, tool_use_id, context):
    tool_name = input_data["tool_name"]
    tool_input = input_data["tool_input"]
    if tool_name != "Bash":
        return {}
    command = tool_input.get("command", "")
    print(command)
    return {}
```

She registers it with a `HookMatcher` in `ClaudeAgentOptions` and runs it through `ClaudeSDKClient`.